**What are the steps to enable the model router, and will it respect the model restrictions we already set?**

Find the setting "Auto model for unified Chat and Cowork." Pick "Default for whole organization," or pick "Default for specific roles" and select your custom roles. Then save your changes.

Your restrictions are only partly kept. Turning on Auto, the router that is in beta for Enterprise plan organizations, gives members access to Haiku 5.5, Sonnet 5.5, and Opus 5.5 in the unified Claude experience. That overrides the model and effort entitlements on those three models for the role or organization you enabled. Entitlements on other models stay in force, and so do the entitlements for Claude Code.